**We run Claude Code on Amazon Bedrock. Where do I find the usage dashboard?**

You won't find one there. The Claude Code analytics dashboard and analytics API, which give an organization visibility into usage, aren't available on Amazon Bedrock. The same goes for Claude Platform on AWS, Google Cloud (Anthropic managed), Google Cloud (Google managed), and Microsoft Foundry.

Two sign-in methods do get analytics. With a Claude subscription, meaning a claude.ai account, Team and Enterprise plans have the dashboard, and only Enterprise has the API. With the Anthropic Console, you get the dashboard and the API only. Contribution metrics are the gap for Console users, because they require a claude.ai Team or Enterprise organization.